Service bulletins for a regional bus operator are drafted by agents, and the sessions are started by a deployment in Claude Managed Agents instead of by the developer's own creation call. He is unsure where a spending limit can go when that call is not his to edit.

The limit goes on the deployment. In the Managed Agents beta (header `managed-agents-2026-04-01`), deployments accept the same budget that sessions do, a hard spend ceiling measured at public list rates, and apply it to each session they start. The value has the usual form:

```json
{"type": "limit", "max_list_cost": {"amount": "200", "currency": "USD"}}
```

The amount is in cents, so every bulletin session that this deployment starts is capped at $2. A session that reaches the cap gets no new model requests and goes idle with a `stop_reason` of `budget_reached`, after any request already in flight completes.